# Scheduling Note: How Many Eval Runs Does a Preserved-Thinking Migration Need?

Budget for two new runs. That figure comes from the three-arm protocol for Claude API integrations on models with preserved thinking: Claude Fable 5.2, Claude Mythos 5.2, Claude Fable 5.1, Claude Mythos 5.1, Opus 5.5+, Sonnet 5.5+ and Claude Haiku 5.5. On these models, each `thinking` block's `signature` records the `system` prompt, `tools` and messages that preceded it. If your harness (the code that builds each request, in any SDK language) rewrites that history, the request either fails (`error`) or loses the reasoning after the edit point (`drop_block`).

The protocol is for projects that have an eval in place. It lines up three arms:

| Arm | Harness | `drop_block` added for the experiment | New run? |
|---|---|---|---|
| 1 | As it is today | No | No |
| 2 | As it is today | Yes | Yes |
| 3 | With the migration fixes | Yes | Yes |

**Arm 1 costs nothing to schedule.** The score that your eval has already recorded for today's harness fills that row. One condition applies: look through the runs behind that score for 400 errors raised by the preserved-thinking check. If there are any, the score is not a clean baseline.

**Arm 2 needs no code fixes.** It measures the unfixed harness, so nothing in the fix work blocks it.

**Arm 3 waits for the fixes.** It shares the `drop_block` setting with Arm 2, and the harness is what separates the two. Arm 2 is the "before" picture and Arm 3 is the "after."

On a calendar, that means checking the old runs for 400s first, running Arm 2 on the unfixed harness, and reserving the last slot for Arm 3.